**Worked Example: A 3P Update with the internal-comms Skill**

Anthropic's internal-comms skill, published in the anthropics/skills repository on GitHub, gives Claude one three-step process for writing any internal communication. This example follows a single request through it. A team lead asks Claude, "Write a 3P update for my team."

**Step 1: Identify the communication type from the request.** The request names its type directly. The skill uses "3P" as shorthand for Progress, Plans and Problems, so the lead wants a team update that covers those three subjects.

**Step 2: Load the appropriate guideline file from the `examples/` directory.** A guideline file holds the instructions for a kind of communication, and the skill has four of them. `examples/3p-updates.md` is for Progress/Plans/Problems team updates, which makes it the match here. The other three are set aside: `examples/company-newsletter.md` serves company-wide newsletters, `examples/faq-answers.md` serves answers to frequently asked questions, and `examples/general-comms.md` serves anything else that doesn't explicitly match one of the other three files.

**Step 3: Follow the specific instructions in that file.** The skill directs Claude to take its formatting, tone and content gathering from the file it has loaded, which in this case is `examples/3p-updates.md`.

Had the lead asked for a company-wide newsletter, the same three steps would apply. The type identified in the first step would differ, the second step would load `examples/company-newsletter.md`, and the third step would follow the instructions in that file.